Ingrid, a release manager, is tired of review comments that mix blocking problems with small preferences and don't say where in the code to look. She is writing a review agent for Claude Code and wants a report layout to borrow.

The sample `code-quality-reviewer` agent in the plugin-dev AI-Assisted Agent Generation Template (Anthropic's anthropics/claude-plugins-official repository) tells the agent to rate issues as critical, major or minor and to report in this form:

```markdown
**Output Format:**
Provide a structured review:
1. Summary (2-3 sentences)
2. Critical Issues (must fix)
3. Major Issues (should fix)
4. Minor Issues (nice to fix)
5. Positive observations
6. Overall assessment

Include file names and line numbers for all findings.
```

Each severity level carries its own expectation, so Ingrid can separate what must be fixed from what is only nice to fix. The final line asks for a file name and line number on every finding.